**GPA order number for inactive Claude for Android subscriptions**

The GPA order number appears on your Google Play receipt and has the format `GPA.xxxx-xxxx-xxxx-xxxxx`. It is one of two identifiers that the Claude Support team accepts when you request a refund for an inactive subscription purchased on Claude for Android. The other is the email address associated with your Google Play account. Contact the team with either one so it can further review the charge and your refund eligibility.